**Q: I already have a Zoom OAuth client. I can just reuse it for Video SDK session and recording calls through Rivet, can't I?**

Not according to the rivet-sdk skill in the partner-built Zoom plugin (anthropics/knowledge-work-plugins). Its "Video SDK API Operations and Recording Workflow" scenario uses the Rivet module `VideoSdkClient`, and the auth it specifies is Video SDK JWT, not OAuth.

The skill names this mix-up as a risk in these words: "Wrong credential type (OAuth client vs Video SDK key/secret)." OAuth client credentials and the Video SDK key and secret are different credential types, and the Video SDK workflow is the one that goes with the Video SDK key and secret.